**Where can I see the smallest working example of a Claude Code plugin?**

Look at `minimal-plugin.md` in the plugin-structure skill, which belongs to the plugin-dev plugin in Anthropic's GitHub repository anthropics/claude-plugins-official. Its full path is `plugins/plugin-dev/skills/plugin-structure/examples/minimal-plugin.md`. The skill ships three complete example plugins, and this is the one its README calls the simplest possible plugin. It walks through a bare-bones sample named hello-world that has exactly one command, showing the directory layout, the contents of each file, a sample session, the situations where the pattern fits, and ways to grow it later.